**Is a seismologist in the wrong field?**

Ravi Anand studies earthquakes at a university. A colleague told him that Anthropic's free research credits are only for biologists, so he dropped the idea of applying.

His field is covered. Anthropic's AI for Science Program supports research in:

- Biology/Life Sciences
- Chemistry
- Medicine/Healthcare
- Environmental Science
- Physics
- Computer Science
- Earth Sciences
- Other fields with potential for significant scientific impact

The colleague was right about the emphasis. Anthropic is particularly interested in applications where Claude can assist with understanding complex biological systems, accelerating drug discovery, analyzing genetic data, and other life sciences applications. That is a focus and does not exclude other sciences. Ravi can complete the program's application form as an Earth Sciences researcher, describing his team and how Claude would be applied to the project through the API.